**EACCES / permission denied when installing Claude Code with npm**

An `EACCES` or permission denied failure during an npm install of Claude Code usually has one of two causes: the install was run with `sudo`, or the global npm directory is owned by root. Do not use `sudo`. One fix is the native installer:

```bash
curl -fsSL https://claude.ai/install.sh | bash
```

The other is to change npm's prefix and then add the `bin` directory under that prefix to your PATH:

```bash
npm config set prefix ~/.npm-global
```